**Removing a plugin from an organization with Go**

Getting rid of an organization plugin takes a DELETE request to /v1/organizations/plugins/{plugin_id}, and the response has its own type, `*anthropic.BetaDeletedPlugin`. A Go program makes this request through Anthropic's Go SDK by supplying the plugin's ID and an `anthropic.BetaOrganizationPluginDeleteParams` value, which the signature names `body`. The call to use is the beta method `Delete` on `client.Beta.Organization.Plugins`.

```go
client.Beta.Organization.Plugins.Delete(
    ctx context.Context,
    pluginID string,
    body anthropic.BetaOrganizationPluginDeleteParams,
) (*anthropic.BetaDeletedPlugin, error)
```